**Q: Is there somewhere to note what a Claude Tag Bundle is for? And what if my form submits only spaces there?**

Use `description`, an optional body parameter (string or null) of the beta Create Bundle request in the Claude Tag API, `POST /v1/organizations/claude_tag/bundles`. It states the purpose of the Bundle, the named set of access Claude can use in Slack, and holds up to 2,000 bytes in UTF-8.

```json
{"display_name": "Support team", "description": "Access for the support channel"}
```

White space at the start and end of the value is stripped. If the value is null or blank, as with your form's spaces, the Bundle simply has no description, and the returned object shows `description` as null.